**Advertising S256 for Claude connector sign-in**

`S256` is the code challenge method that the authorization server behind a Claude MCP (Model Context Protocol) connector should announce in its OAuth metadata. This expectation is separate from how clients are registered, so it applies whether the connector relies on DCR (Dynamic Client Registration), CIMD (Client ID Metadata Document) or pre-registered credentials. When a sign-in fails, read the authorization server metadata and look for the field that carries the value:

```text
"code_challenge_methods_supported": ["S256"]
```